**List keys such as `permissions.allow` in Claude Code settings**

`permissions.allow` is a list key, and Claude Code treats list keys differently from single-value keys. When the same list appears in several settings files, such as `~/.claude/settings.json` and a project's `.claude/settings.json`, Claude Code combines the lists rather than choosing one. Every file can contribute entries, and none removes what another file added. Four keys holding model lists or per-model entries are exceptions with their own rules: `fallbackModel`, `modelPicker`, `availableModels`, and `modelSettings`.